**How to check a claim, mine reviews, and hold off on code**

These steps follow Anthropic's Founder's Playbook for an Idea-stage founder who is still validating a problem.

1. **Send small jobs to Chat.** When a claim needs a sanity check before a board meeting, a dense investor memo needs reducing to one sentence, or a long Slack thread needs making sense of, the playbook points to Chat. It fits a question, a rewrite, or a quick brainstorm because it is fast, conversational, and requires no setup.

2. **Gather what competitors' customers are saying.** The guide says Claude Code can synthesize customer reviews from G2, Capterra, Reddit, and the App Store, surfacing recurring complaints and unmet needs. It treats this as essentially free qualitative research on rivals' customers.

3. **Find the unresolved complaints.** Direct Claude Cowork, the surface meant for research and finished documents, to synthesize competitor reviews from your key sources and list the top complaints existing solutions haven't resolved.

4. **Compare them with your hypothesis.** A match with one or more complaints is, according to the playbook, strong evidence of problem-solution fit, the condition for leaving the Idea stage. No match is also worth knowing.

5. **Save production code for later.** The playbook places research and validation before asking Claude Code for a first line of production code. When the time comes to write, test, or ship software, Claude Code is the agentic coding environment for it, with direct codebase access, Plan Mode, diffs, git integration, and local, IDE, or sandboxed cloud environments. The guide says lean teams use it to ship features, migrate legacy MVP code, and go from prototype to production without waiting on more headcount.